**Is 64,000 always the right output limit for agentic work on the Claude API, whichever model I pick?**

Not always: it is the fallback. `max_tokens` caps the output of a single response, and the first step in choosing it is to read your target model's section of the Effort parameter documentation. If that section recommends a `max_tokens` value, use that number in place of 64,000. If it doesn't, set 64,000 for agentic work, which is also the published starting point when effort is `xhigh` or `max`. Where a single cut-off attempt would be costly, you can go up to the model's maximum output. Repeat the check whenever you change models, and stream responses this large.